# Questions about reading a Claude Tag channel in Terraform

These answers concern the `anthropic_beta_claude_tag_slack_channel` data source in the Anthropic Terraform provider (public beta), which reads a Slack channel set up for Claude Tag.

**`updated_at` is later than before, yet every setting looks the same. Is that expected?**
Yes. The timestamp moves whenever a setting changes, but it can also move when something changes that no response holds. Treat a later value as a signal to read the channel again and not as evidence of a changed setting.

**A Bundle was detached and `updated_at` stayed put. Why?**
Attaching or detaching a Bundle does not move `updated_at` by itself.

**Which setting covers Slack guests?**
`settings.guest_policy` says what Claude does in the channel while a Slack guest is in it. The data source nests three options under it: `allow`, `channel_only` and `restrict`.

**How can I see a guest policy that was set above the channel?**
Set `include_inherited = true`. The `settings` attribute then holds what applies once the settings levels above the channel are taken into account, and each member of `sources` names the level that its value comes from, including `sources.guest_policy`. Without that argument, or with `false`, you see only what the channel itself stores.

**Do instructions follow the same rule as the guest policy?**
No. For `guest_policy`, the nearest level that sets it decides. For `instructions`, the text from every level that sets it is joined, with the broadest level first.